If you want to be notified whenever a new vulnerability finding is added in Claude Security (beta, Enterprise plans), a webhook delivers that notification. To read or resolve findings from inside Claude or Claude Code, use the Claude Security connector, which is an MCP (Model Context Protocol) connector. The same reading and resolving can also be done through the Claude Security API.